Discover is the staging phase of the openshell-policy quickstart in anthropics/claude-quickstarts. It is done on tasks you chose, with nothing in reach that you would mind the agent touching. Set `profiles.<name>.proposals: true` and start all three services: dispatcher, reviewer and audit collector. Run the agent on real tasks, and each network rule it asks for is decided at once. Then run `agentpolicy promote`, which prints grants that were given and used, and `agentpolicy shrink`, which prints unused starting grants. Repeat until promote has nothing to add.